**Why a local session shows old tags or none**

After a tag is changed, a Claude Compliance API local session keeps showing the earlier tags until the session makes another inference call, because only the latest retained call's tags are reported. An empty result has two possible causes: that call carried no tags (a call made in a project is one example), or the organization's tags aren't served. The key-text-to-value-text map that behaves this way is the `tags` field.